Hikers send a bird identification app a typed note, a snapshot, and sometimes a recording of the song. The developer wants to learn which of these reach Claude through her OpenAI SDK code.

For messages with the `user` role, the OpenAI SDK compatibility layer for the Claude API fully supports plain string content, `text` parts, and the `url` of `image_url` parts. Notes and photos are therefore covered. The image `detail` sub-field is ignored, and so is the message's `name`. Recordings are another matter: a content part of type `input_audio` makes the request return a 400 error, and a `file` part does the same. She strips those parts before sending. Should the app later need to read PDF field guides, PDF processing is available in the native Claude API.